**`ccr_agent_slack_binding_created` links two kinds of ID**

`ccr_agent_slack_binding_created` is the Activity Feed event that connects a Claude Tag agent ID to Slack's own IDs. It holds the `cagt_` ID in `agent_id`, along with `slack_team_id` and `slack_channel_id`, and the channel field is empty for a workspace. The link matters because no response of the Claude Tag API (beta, Claude Enterprise only) contains the agent ID. The match is possible only if the feed recorded this event.